**Entering a domain or a localhost address when importing MCP servers**

Typing only `example.com` into the MCP Inspector web client's Server Card import (available since 2.21.0) makes the Inspector request `https://example.com/.well-known/ai-catalog.json`. For a server running locally, enter the full address, for example `http://localhost:3000/.well-known/ai-catalog.json`. The Inspector recognizes the `/.well-known/ai-catalog.json` ending and handles that URL the same way. Either input is read as an AI Catalog, the document in which a domain lists several Server Cards describing remote MCP servers.